**`sandbox.allowUnsandboxedCommands` (Claude Code managed setting)**

`sandbox.allowUnsandboxedCommands` determines whether Claude Code may run commands outside the sandbox. Setting it to `false` blocks unsandboxed execution. Placed in managed settings, the centrally controlled tier that outranks command-line arguments, project settings and user settings, the value is enforced for the organization. On Claude Enterprise, it reaches clients either from the admin console (server-managed) or through device-level deployment by IT (endpoint-managed).

```json
{
  "sandbox": {
    "allowUnsandboxedCommands": false
  }
}
```